Speed sometimes comes at the price of eval score in a Claude application, and a timing alone won't reveal the trade. Each candidate change needs two numbers, its score on the project's eval and its time, compared with today's setup before anything is applied. The examples of this risk in the `/claude-api latency-optimize` workflow are switching to a smaller model and lowering the effort level.